One extra month before retirement was available under Anthropic's November 23, 2026 deprecation notice, on a condition tied to prior use. The condition was evaluated per Azure subscription: had it sent the model requests before January 22, 2027? If so, its retirement date was February 22, 2027. If not, the standard date of January 22, 2027 applied, as it did on the Claude API. This arrangement concerned Claude Opus 4.5 (`claude-opus-4-5-20251101`) on Microsoft Foundry.